Sales coaches at Anneke's company leave written feedback for their reps, and she is building an internal panel where they can read earlier remarks, post new ones, fix a typo, or withdraw a remark altogether.

The Zoom Revenue Accelerator API handles these as conversation comments, with four operations on two paths:

```
GET    /zra/conversations/{conversationId}/comments
POST   /zra/conversations/{conversationId}/comments
PATCH  /zra/conversations/{conversationId}/comments/{commentId}
DELETE /zra/conversations/{conversationId}/comments/{commentId}
```

GET reads a conversation's comments (`getConversationCommentsById`) and POST adds new ones (`addConversationComments`); both need only the conversation ID in the path. Editing with PATCH (`editConversationCommentById`) and deleting with DELETE (`deleteConversationCommentById`) target one comment, so the path also carries its `commentId`. Anneke finds these in the Revenue Accelerator reference of the Zoom plugin, a partner-built Claude plugin in the anthropics/knowledge-work-plugins repository.